Diego is reviewing a colleague's pull request at a tutoring company. The code builds the signed pass that lets their Linux program into a video session, and he wants a checklist of the fields that the pass should carry.

The Session Join Pattern guide in the partner-built Zoom plugin (Anthropic's knowledge-work-plugins repository) shows the payload of a Zoom Video SDK JWT, the token required to join a session. It has five fields:

```python
payload = {
    "app_key": sdk_key,
    "iat": iat,
    "exp": exp,
    "tpc": session_name,
    "role_type": role_type,  # 0=participant, 1=host
}
```

`app_key` holds the SDK key, `iat` is the issued-at time, `exp` is the expiry time, `tpc` is the session name, and `role_type` sets the role. The SDK secret is not among the fields, because it is used to sign the token. Diego checks in particular that the session name is stored under `tpc`.